**Where experiments go in a workshop agent's README**

Experiments with an agent in anthropics/agent-sdk-workshop fall into three groups: changing which components the agent has, tuning its instructions, and trying different inputs. The repository's agent README template gives these groups the subheadings "Component selection", "The system prompt" and "Good test prompts" respectively. All three are nested under one parent heading, which the template names "What to tinker with".